Between site visits, a freelance web developer wants to check her project budget on her phone. Back at her desk she spends most of the day in Claude Code, and she hopes to open the same budget there too.

The phone works, and Claude Code doesn't. Claude Sheets, the spreadsheet built into Claude, runs on web, desktop, Claude for iOS, and Claude for Android. It isn't available in Claude Code. The feature is in beta on Pro, Max, Ultra, Team, and Enterprise plans. It's on by default on Team plans and off by default on Enterprise plans.

She can ask Claude for the budget in a chat, and the sheet is saved in the Artifacts tab. At her desk she uses Claude on web or desktop to work in it, and on the road she uses the iOS or Android app.